**Lead Maintainer succession in MCP**

Lead Maintainer succession in the Model Context Protocol (MCP) project begins with the departing Lead Maintainer's written notice. If that person cannot give notice, it begins when the remaining Lead Maintainers or the Core Maintainers determine that they are unable to continue serving. Any remaining Lead Maintainers appoint the successor, by majority vote if more than one remains, and keep governing until then. With none remaining, Core Maintainers appoint a successor by majority vote within 30 days, and the project operates by two-thirds vote of Core Maintainers until a new Lead Maintainer is appointed.